# Decision guide: which control gives Claude Tag the access it needs?

Claude Tag is Claude working in Slack on Team and Enterprise plans. After launch, its reach is managed under **Claude's access** at `claude.ai/admin-settings/claude-tag`, and the right control depends on what Claude has to reach.

**Is it a tool Claude should use with its own credentials?** Click **Add** on the **Claude's connectors** tab. That tab records each connected service, its credentials, and the places where Claude may use it.

**Is it another GitHub repository?** Open the **GitHub** page from the **Claude's connectors** tab and grant the repository there.

**Is it an API that has no credential?** Go to a bundle's page and choose **Add > Domain** under **What's in it**.

**Does Claude need to open pages on a site?** In an Anthropic-hosted environment, that is set with **Environment** on the **Advanced** tab. The tab exists on the **Slack** page and on each workspace's or channel's page.

**Does one channel need more than the default?** Open that channel's page from the **Channels** tab, click **Add** under **Claude's access**, and pick an item such as **Connector**, **Domain**, or **Bundle**.

**Do several places need the same setup?** Use a bundle, which groups connectors, repositories, domains, plugins, and instructions under one name so that the set can be added in more than one place. Bundles live on the **Bundles** tab.

**Is the access a member's own claude.ai connector?** An admin connects nothing for these. The **Personal connectors** tab covers what Claude holds for review when it uses them, and organizations on the Enterprise plan can require review of personal connector results there.